# How a self-hosted Stop hook keeps Claude going or lets it stop

Empty stdout means Claude may stop; an object of this shape on stdout nudges Claude to continue:

```json
{"decision":"block","reason":"..."}
```

Those are the two outcomes of the reference script that Claude Code self-hosted runners (public beta on Team and Enterprise) can run each time Claude finishes a response. The `reason` string holds the request, such as asking Claude to push unpushed commits. Before deciding, the script reads the JSON payload that Claude Code sends it on stdin with `in=$(cat)`. The script that follows this contract is the Stop hook `stop-hook-nudge.sh`.